Having mismatched thinking dropped or rejected on request is conditional on Claude Haiku 5.5 and Claude Sonnet 5.5: thinking must be configured as `{"type": "adaptive"}`. An application that compacts a conversation (beta), retains some turns and uses a different thinking setting on those models has two choices. It can ensure that all the conditions for kept thinking to stay valid are met, or it can strip the `thinking` and `redacted_thinking` blocks out of the retained turns. The Claude API field restricted in this way is `block_binding`, which contains `prefix_mismatch_behavior`.